Interleaving, in an effort sweep on the Claude API, means alternating the effort levels over time. With three levels under test on an eval, the runs rotate through the first, second and third and then repeat, instead of finishing every run of the first level before the second begins. Measured seconds depend on traffic load, time of day and the network, so alternating exposes each level to a similar mix of conditions.